**`argument-hint` and `arguments` in a Claude Code skill**

Two optional frontmatter fields in a Claude Code skill's `SKILL.md` deal with arguments. `argument-hint` is text displayed during autocomplete to indicate what the skill expects, such as `[issue-number]` or `[filename] [format]`. `arguments` declares named positional arguments that the skill content can reference through `$name` substitution. It accepts a space-separated string or a YAML list, and the names map to argument positions in order.

```yaml
---
name: convert
argument-hint: "[filename] [format]"
arguments: filename format
---

Convert $filename to $format.
```

Here `$filename` refers to the first argument and `$format` to the second.